**Q: Building a news-digest bot on Google Cloud. Do I need a particular Claude model for web search, and can the bot be a Managed Agent?**

Model choice isn't the constraint, because the web search tool is available on every model. The answer depends on which Google Cloud offering you use.

Claude Models on Google Cloud (Anthropic managed) supports web search in both the Messages API and Managed Agents, as do the Claude API and Claude Platform on AWS. For Claude Models on Google Cloud (Google managed), web search availability is listed for the Messages API only, and it is limited to the basic `web_search_20250305` tool. Microsoft Foundry is likewise listed with the Messages API only, whether hosted on Azure or hosted on Anthropic. For a Managed Agents bot on Google Cloud, use the Anthropic managed offering.